**Do I need to hand-write HTTP requests for Claude Managed Agents, or do the Anthropic SDKs cover it?**

The Anthropic SDKs cover it. They include beta Managed Agents support for `/v1/agents`, `/v1/sessions`, `/v1/environments` and related resources. Since the support is in beta, look for it under the beta names in your language's SDK. A quick way to locate the bindings is to search the SDK's GitHub repository for `BetaManagedAgents`, `beta.agents` or `beta.sessions`, or for the equivalent namespace in that language. The spelling varies: Python uses `client.beta.agents`, Go uses `client.Beta.Agents`, and Java uses `client.beta().agents()`, so confirm the form for your own SDK.